Most of the time a nonprofit saves with Claude comes from connectors and skills, so its AI use policy should list the ones that are switched on and encourage their use. The same paragraph states whether memory is on and asks staff to keep work in the organization's Claude account, away from personal AI accounts. Claude Academy's example marks Salesforce as not yet connected, shows Gmail and Google Drive as connected and encouraged, and routes any other connection through the policy owner first. The tutorial calls this fifth policy decision "Which tools."